**Q: My saved Small Business plugin profile is old and has no currency line. Do I have to sit through the whole interview again?**

You shouldn't have to. The smb-onboard skill in Anthropic's Small Business plugin covers return sessions where the `## Business context` block (the stored owner profile) exists but has no Country, Currency or Financial year end line, as happens with profiles written before those fields existed. Claude is told to read the values from the accounting ledger if one is connected. Otherwise it asks the one locale question: "Which country is the business in, and what currency do you invoice in?" It updates only those three fields, and the instruction closes with "Do not re-interview."